A warehouse agent can read stock levels through an MCP server and has a reorder tool with a permission policy set on it. Before a job across forty sites, the developer asks whether spun-up helpers could gain extra access or skip that policy.

In Claude Managed Agents (beta), those helpers are inline agents, defined by the workflow (the program an agent writes to run many agents). Their tools, MCP servers, and skills are a subset of the session agent's, the agent the session runs, so nothing is added. The reorder tool keeps its permission policy. An inline agent uses its MCP servers with the credentials the session resolves for them.

An inline agent gets all of the session agent's tools, MCP servers, and skills, but the API doesn't guarantee that, so the developer shouldn't count on every helper having the full set.